**Q: My chat app lets people go back and reword an old message. I've always assumed the history I send to the Claude API is mine to rewrite however I like. Is that safe on Claude Opus 5.6 if I also pass its reasoning back in?**

That assumption can fail here. With Claude Opus 5.6 (`claude-opus-5-6`), a request that sends thinking blocks back, meaning the blocks that hold the model's thinking, can be rejected with a 400 error if you have edited earlier turns of the conversation.

Anthropic's documentation explains this behavior under the name "preserved thinking", which is the term to search for. Thinking is adaptive and always on in Claude Opus 5.6, so read that explanation and test your message-editing flow before you ship it on this model.